`Streaming response ended before any complete data was received. Retrying without streaming.` is a Claude Code warning about a stream that finished empty. The model provider's streaming response completed but delivered no usable data, so Claude Code sends the request again without streaming to finish the turn. You see the warning at most once per session, and only in interactive sessions. Versions before v2.1.239 made the same non-streaming retry but gave no notice.